**Our Claude Models on Google Cloud setup is the Anthropic managed kind. A colleague says `vertex` covers all of Google Cloud in Rust. True?**

Your colleague is only half right. The Anthropic Rust SDK (beta) has two Google Cloud clients, and the choice depends on who manages the offering. Claude Models on Google Cloud (Anthropic managed), which is yours, needs the Cargo feature `google-cloud` and the module `google_cloud` from `anthropic::platforms`. Watch the punctuation: the feature has a hyphen and the module has an underscore.

`vertex` is the name of both the feature and the module for Claude Models on Google Cloud (Google managed). That client is built like so:

```rust
use anthropic::platforms::vertex;

let client = vertex::ClientBuilder::from_env()
    .region("global")
    .project("my-project")
    .build()?;
```